An agent that needs to execute an AWS API call, run a Python script in a sandboxed environment, or follow a curated skill has to authenticate first, using the IAM credentials that the user already has. An agent that only wants to search AWS documentation or retrieve service information can do so without authenticating. These are the access rules of the AWS MCP Server, which the Claude marketplace lists as "AWS MCP".